The egress gateway in self-hosted Claude Managed Agents limits the hosts that sandboxes can reach. It is one of three controls that you can use together with risk detection, the daily review of agent sessions for risky behavior. The other two are credential vaults, which keep credentials out of the agent's prompt and sandbox, and permission policies, which decide each tool call before it runs.